**What's the point of `allowed_domains` when I already filled in `allowed_hosts`?**

*Feels like typing the same sites twice in my Claude Managed Agents setup.*

The two settings live in different places and do different jobs. In Claude Managed Agents (beta), `allowed_hosts` belongs to the environment's `limited` networking configuration. It names the reachable hosts and also applies to the `web_search` and `web_fetch` tools.

`allowed_domains` belongs to the `web_search` tool. When your sites appear there as well as in `allowed_hosts`, `web_search` searches those sites. So for an agent meant to search `docs.example.com`, enter that host in both lists. The tool setting is spelled `allowedDomains` in the Java and PHP SDKs and `AllowedDomains` in the C# and Go SDKs.